# Briefing: limits on input and redraw hooks in Claude Code mods

A mod is a Claude Code plugin whose hooks respond to events. Hooks tied to typing, clicking, and redrawing work under much tighter numbers than the rest, and Claude Code skips a hook that overruns a time limit.

For comparison, an ordinary hook may execute for 40 seconds per event on v2.1.339 or later, or 10 seconds on earlier versions.

**Two 50-millisecond budgets, counted differently.**

| | `prompt.edit` | `ui.key` (v2.1.333 or later) |
| :- | :- | :- |
| Who gets the 50 ms | One hook, for one event | All `ui.key` hooks combined, for one key press |
| Mods API (`$`) calls | Not counted, except `$.clock.sleep` | Counted |

A `prompt.edit` hook follows the general rule for a hook's own execution time, which also excludes time inside `next`. So 30 milliseconds spent in `$.fs.read` cost a `prompt.edit` hook nothing, while in a `ui.key` hook they use up more than half of the time that all such hooks share.

**Redraws.** A mod asks for a redraw like this:

```js
$.ui.invalidate('ui.render');
```

Claude Code throttles these to 10 a second. The rate is 30 a second in the terminal for three places: the visible pane, the expanded band, and the hint line under the prompt. Calls that come too soon are coalesced.

**Clicks.** The `ui.pointer` event passes along two clicks a second. Extra clicks are dropped by the app, so a counter that expects every rapid click will come up short.